The `quote-build` skill in Anthropic's Claude for Manufacturing plugin warns that customers frequently bundle a scope change into what sounds like a price negotiation. Its example reads: "Can you do $3.80? And we'd need the first article two weeks earlier." Claude is told to separate the two, price the scope change as a scope change, show it as its own line in the revision, and let the estimator decide whether it is a concession or a new requirement. The skill says silent absorption makes margin disappear without anyone being able to point at where.